**Q: How do I invoke the USAFacts connector in a Claude chat?**

Start your prompt with "use usafacts". The listing for the USAFacts Government Data Connector says that any prompt beginning with those words uses the connector, and you then ask your question. For example:

```
use usafacts How is the population in my state changing?
```

The question in that example is one of the starter prompts that the listing suggests. After the opening phrase, you can also ask about topics like unemployment, housing, inflation, federal spending and the national debt. The connector links Claude to government data organized and maintained by USAFacts.